**Lecture notes for network engineers: what a Claude Enterprise MCP tunnel puts in your network**

When claude.ai members use a private Model Context Protocol (MCP) server through an MCP tunnel, the traffic passes through software that you operate. That software, the tunnel stack, is a small set of containers from images that Anthropic publishes. You deploy it with Helm on Kubernetes or with Docker Compose on a Linux host, and each such deployment is called an install. A typical install has three parts: `tunnel-client`, `mcp-proxy` and `setup`.

*Direction of the connection.* Your side opens it. The tunnel client, `tunnel-client`, connects out to Anthropic and stays connected. When a member uses the connector, Claude's request arrives encrypted at the tunnel client, which passes it, still encrypted, to the proxy. `mcp-proxy` decrypts the request and sends it to the MCP server. The response returns along the same path.

*Extent of encryption.* TLS protects the request from Anthropic to the proxy. What happens next depends on the route, the entry that points to the server's internal URL. With an `http://` route, traffic between the proxy and the MCP server is unencrypted.

*How the proxy is trusted.* Anthropic needs a way to verify the proxy's server certificate. The `setup` component creates that certificate along with the certificate authority (CA) that signs it, then adds the CA to the tunnel, which lets Anthropic do the verification. Scheduled runs of `setup` renew the certificate. The component relies on the tunnel certificate API, which is in beta, unless you use your own certificates.